Silence on the stream during generation, followed by a finished piece of text, is the default behavior of a Claude Managed Agents session (beta). The response is held until the underlying model request completes, and then it is emitted as a buffered `agent.message` event. A terminal client or web view that needs to show the answer as it is being written should use response previews with event deltas.